The DRAFT disclaimer in the example Step 4 summary of Anthropic's clinical-trial-protocol skill (anthropics/life-sciences repository) states that the generated protocol is preliminary. It lists five things the protocol requires: biostatistician review and validation of sample size, clinical expert review of all content, IRB (Institutional Review Board) approval before implementation, FDA Pre-Submission or IND/IDE feedback, and legal/compliance review. IND stands for Investigational New Drug and IDE for Investigational Device Exemption.